# The life of `ca.key` under an MCP tunnel's "Your own CA" option

In a Claude Enterprise MCP tunnel on Kubernetes, "Your own CA" means that you create the certificate authority (CA) and hand it to the stack's setup component. Its private key, `ca.key`, passes through four stages.

**Creation.** The key and `ca.crt` come from one command, run in a new, empty directory and for this tunnel only:

```bash
(umask 077; openssl req -x509 -newkey ec -pkeyopt ec_paramgen_curve:secp384r1 \
  -pkeyopt ec_param_enc:named_curve -nodes -sha384 -days 1825 -keyout ca.key -out ca.crt \
  -config <(printf '%s\n' '[req]' prompt=no distinguished_name=dn x509_extensions=ca \
    '[dn]' 'CN=MCP Tunnel CA' '[ca]' basicConstraints=critical,CA:TRUE,pathlen:0 \
    keyUsage=critical,keyCertSign,cRLSign subjectKeyIdentifier=hash))
```

**Entry into the cluster.** Once you and an Owner have added the CA to the tunnel, `values.yaml` gets a replacement `certificates` block:

```yaml
certificates:
  caSecret: tunnel-ca
```

The Secret is created from the directory holding both files (substitute your install name if it isn't `mcp-tunnel`):

```bash
kubectl -n mcp-tunnel create secret generic tunnel-ca \
  --from-file=ca.crt --from-file=ca.key
```

From this point, everyone with read access to the namespace's Secrets can read the key. In a Docker Compose deployment, the same holds for anyone who can read `data/`. That exposure is why your company CA never takes this role. The "Setup token" option carries the same exposure, because its setup component stores the CA and the server certificate in the `mcp-tunnel` Secret.

**Cleanup.** A freshly generated `ca.key` moves from its directory to your secrets manager. If you reused a CA, you delete your working copy instead.

**Replacement.** The CA lasts 5 years, the 1825 days in the command, and you replace it while more than 90 days remain.